Owners book visits through a veterinary clinic's chat assistant, which runs on Claude. When a booking goes wrong, the developer opens his application log beside whatever he can learn about the request on Anthropic's end and tries to line the two up by timestamp.

Claude Platform removes that matching work with OpenTelemetry (OTel) tracing, which has two sources. SDK tracing produces spans from the Anthropic SDK in his code, and API tracing produces spans from the Claude API. A span is one step, such as a model request or a tool use, and a trace is the whole record of one request. Either source works alone. With both enabled, the SDK spans and the API spans for a request land in the same trace, so he reads one record. API tracing, alone or combined, requires the Admin permission.